A business journalist, Helena, wants to know why a company's sales moved, but her PDFs hold only tables. She wonders what a multi-model pipeline does when the explanation she asks for is simply absent.

The sample run of the Claude Cookbook recipe "Using Haiku as a sub-agent" (published March 13, 2024) shows one such case. The Claude Haiku 5.5 sub-agent, the model call that read Apple's Q1 FY2023 statement, answered "Not reported in this document" for the key contributors to sales changes. It explained that the statements contained no management discussion and analysis (MD&A), the commentary that typically explains what drove sales changes. Claude Opus 5.5, which wrote the final answer, carried the gap forward as a caveat: its contributors were derived from reported category and segment figures, not from management's stated reasons. Helena can use the same pattern, keeping in mind that this result comes from one sample run.